Porting a class-scheduling helper for a dance studio from another framework, a freelancer copies the old configuration over unchanged. There, every setting lived inside one named block, so her first draft for Claude Managed Agents looks like this:

```json
{"agent": {"name": "Studio scheduler", "model": "claude-opus-5-6"}}
```

That shape does not match the API. Creating an agent, which is the saved and versioned configuration that sessions later reference by ID, takes a flat request. `model`, `system`, `tools` and the other fields sit at the top level of the body sent to `POST /v1/agents`, with no `agent:{}` sub-object around them. The corrected body removes the wrapper:

```json
{
  "name": "Studio scheduler",
  "model": "claude-opus-5-6",
  "system": "Help staff arrange weekly dance classes."
}
```

When she later adds `tools`, `mcp_servers` or `skills`, each goes beside `name` and `model` at that same level.